**I'm new to administering Claude Tag. I connected a Google Cloud identity, and Claude reports "request blocked: Google (gcp) credentials aren't enabled for this organization". Which setting did I miss?**

The fix here goes through Anthropic. This HTTP 403 reason means that a Google Cloud identity is connected in a bundle, but Google Cloud federation is off for your organization. Contact your organization's Anthropic account team about it.

Retrying in the meantime won't help, because Claude Tag errors that begin "request blocked" are refusals made on purpose. They differ from a 503, which is temporary.